**I have about two hundred interview notes, survey answers and support tickets. Can Claude turn that pile into customer personas, or do I need to summarize it all first?**

No pre-summarizing is needed. Claude can analyze all of your research at the same time, including interviews, surveys, support tickets and sales call notes. Reading everything together lets Claude spot behavioral trends across hundreds of data points, the kind of patterns you would miss going through files one by one. The personas it builds (profiles of your typical customer types) come from how people actually use your product and not from your team's assumptions about who they are.